**Model Context Protocol (course module)**

"Model Context Protocol" is the module about MCP, the protocol's abbreviation, in the Claude Academy course "Building with the Claude API". Its lessons, in order, are Introducing MCP, MCP clients, Project setup, Defining tools with MCP, The server inspector, Implementing a client, Defining resources, Accessing resources, Defining prompts, and Prompts in the client. A "Quiz on Model Context Protocol" completes the module.